**Questions and answers about helpers and output features in the Anthropic TypeScript SDK**

**When did anthropic-sdk-typescript get toolRunner?**
The toolRunner helpers were added on 2025-09-17 in version 0.63.0. Custom headers for toolRunner followed nine days later in 0.64.0 (2025-09-26). AbortSignal support for the tool runner came much later, in 0.84.0 (2026-04-07).

**Should the message format go in `output_format` or `output_config`?**
From version 0.72.0 (2026-01-29), it is sent in `output_config`. That release added Structured Outputs in the Messages API and migrated away from `output_format`. The earlier 0.69.0 (2025-11-14) had supported structured outputs as a beta.

**What else did 0.72.0 include?**
It added helper functions for the MCP SDK, where MCP is the Model Context Protocol.

**Which release first supported agent skills?**
Version 0.67.0 added agent skills support on 2025-10-16.

**Can a tool result contain a document?**
Support for documents in tool results was added in 0.62.0 (2025-09-10), one release before toolRunner appeared. Search Result Content Blocks are older, with support added in 0.56.0 (2025-07-03).

**What came in 0.79.0?**
Released on 2026-03-16, it added support for filesystem memory tools and made the thinking display setting generally available.

**Is there an SDK for Foundry?**
Yes. The repository added a Foundry SDK in version 0.70.0 on 2025-11-18, four days after the structured outputs beta arrived in 0.69.0.